**Interpreting `ttlMs` values**

`ttlMs`, the time-to-live field from the Model Context Protocol (MCP) proposal SEP-2549 (created 2026-04-09, Final), has two cases:

- **0**: the response SHOULD be considered immediately stale, and the client MAY re-fetch every time the result is needed.
- **Positive**: the client SHOULD consider the result fresh for that many milliseconds, counted from when it received the response.

These rules reflect the accepted design; implementers should confirm them against the current MCP specification.